Microsoft Foundry handles fast mode at the deployment level, under both hosting options: hosted on Azure and hosted on Anthropic. Fast mode is Claude's faster inference configuration, and on Foundry it has its own model IDs, which end in `-fast`. Send Messages API requests to a deployment of the fast mode model and leave the `speed` parameter out. Claude Fable 5.2 on Foundry hosted on Anthropic, for example, has the fast mode ID `claude-fable-5-2-fast`.